**Where the promptable distinction carries the most weight**

The promptable/non-promptable distinction separates Claude offerings with open-ended instructions and output from those that reliably limit one or both. It applies when you offer your own customers (end customers) Enterprise Frontier Safeguards (EFS) or, on certain models, zero data retention (ZDR). Three situations raise its importance:

* You want to serve end customers who aren't eligible.
* Your product uses Claude in more than one way, such as a recap and a chat.
* You plan to change what end customers can enter or see.